# Design note: platform, limits and retention for files in Claude Managed Agents

This note records the constraints that shape a service that hands files to an agent in Claude Managed Agents.

**Release status.** The product is in beta, and its beta header is `managed-agents-2026-04-01`. File support is beta on the Claude API, on Amazon Bedrock, on Claude Platform on AWS and on Claude Models on Google Cloud (Anthropic managed).

**Input path.** The standard design has two stages. The service uploads a file through the Files API, then mounts it in the sandbox of a session, where the agent reads and processes it. Amazon Bedrock differs: sessions there receive files without the Files API. A service that targets Bedrock alongside another platform should keep its file-delivery code separate for each.

**Capacity.** Files are mounted as entries in the session's `resources` array, one entry per file, each with `type` set to `"file"`, a `file_id` and an optional `mount_path` such as `/config.json`. The ceiling is 500 files per session. A batch job with 1,200 input files mounted individually would need at least three sessions.

**Retention.** Claude Managed Agents is not eligible for zero data retention (ZDR). The only exception is self-hosted Managed Agents under Legacy ZDR. Sessions are stateful resources, and a session's transcript persists until you delete it. The service therefore owns the decision about when transcripts are removed.